URL sources and the Files API are two input sources for images and documents, and Claude Models on Google Cloud (Google managed) supports neither of them. On this offering, which Google operates as part of Agent Platform, a request can't supply an image or document by URL or through the Files API. Code migrating from Claude Models on Google Cloud (Anthropic managed) should be checked for both before it moves.